**Handling issues, fork pull requests and external comments**

A workflow that feeds issues, pull requests from forks or comments from outsiders to Claude Code is processing untrusted input, and the Claude Code Base Action is not the supported tool for it. Its README recommends an action that adds two things: permission checks on the actor, and restoration of project configuration from the base ref when running in a PR context. The action that supplies both, and is supported for these cases, is `anthropics/claude-code-action`.